**Q: I was about to import `github.com/anthropics/anthropic-sdk-go` for a new Go project that calls Claude. Is that the whole path?**

The Claude API quickstart uses a path ending in `/v2`, both when fetching the Anthropic Go SDK and when importing it. Set up the module this way:

```bash
mkdir claude-quickstart && cd claude-quickstart
go mod init claude-quickstart
go get github.com/anthropics/anthropic-sdk-go/v2
```

In `main.go`, import the identical path:

```go
import "github.com/anthropics/anthropic-sdk-go/v2"
```

Although the path's last element is `v2`, the package name is `anthropic`. Your code therefore refers to identifiers such as `anthropic.NewClient()` and `anthropic.MessageNewParams`. After writing the request in `main.go`, launch it from the module directory with `go run .`.